Code Review, Claude Code's pull request review service, reads `REVIEW.md` from the default branch when that branch is protected and the pull request either targets it or targets a branch that no ruleset protects. In this setup the review gets the root file, the files that the root file includes with `@` lines, and most subdirectory `REVIEW.md` files. Files in or below subdirectories with certain names, such as `tests` or `fixtures`, are skipped.